**Q: Going remote with my MCP server. Does the skill have starter setups for specific hosts or frameworks?**

Yes. For Model Context Protocol (MCP) servers on the remote Streamable HTTP path, the reference `build-mcp-server` skill includes scaffolds for Cloudflare Workers and for portable Express/FastMCP setups. The skill is the entry point of the `mcp-server-dev` plugin, a set of agent skills that guide an AI coding assistant through server design and implementation. Remote Streamable HTTP is the path it recommends by default when your server wraps a cloud API, so those scaffolds apply to that kind of project.